**Letting readers check a rules answer**

Board-game players paste a link to an online rulebook into a referee bot and ask it to settle a dispute. The losing side always wants to see the passage behind the ruling, but responses carry no references.

Claude's web fetch tool has citations turned off by default. Web search differs, since its citations are always enabled, and developers used to it can miss this switch. Adding `"citations": {"enabled": true}` to the tool allows Claude to cite specific passages from the documents it fetched. In the Python SDK:

```python
client = anthropic.Anthropic()

response = client.messages.create(
    model="claude-opus-5-6",
    max_tokens=4096,
    messages=[{"role": "user", "content": "Per https://example.com/rules, can I trade twice in a turn?"}],
    tools=[{"type": "web_fetch_20250910", "name": "web_fetch", "citations": {"enabled": True}}],
)
```

This is a Messages API option. Web fetch in the Claude Managed Agents toolset comes without `citations`.